**How to Review a /claim-chart Spreadsheet**

These steps are for an attorney reviewing a workbook produced by the `/claim-chart` skill in the litigation-legal plugin of Anthropic's claude-for-legal repository.

**Find the file.** Claude is told to surface the path. If matter workspaces are enabled and a matter is active, look in `~/.claude/plugins/config/claude-for-legal/litigation-legal/matters/<matter-slug>/claim-charts/`; otherwise look in `~/.claude/plugins/config/claude-for-legal/litigation-legal/claim-charts/`. The matter's `history.md` receives a one-line entry. The skill also requires the active matter to be confirmed before writing, which keeps one matter's chart out of another's folder.

**Read the top row.** It holds the work-product header and a notice. The notice says that the chart takes on the privilege and confidentiality status of the documents it was derived from, and that sharing it beyond the privilege circle can waive privilege. It directs storage with the matter's privileged files and states that nothing in the chart has been filed or served.

**Work row by row.** Each row is one element, or one element × target pairing when multiple targets are compared. Hover over an evidence cell to see the verbatim quote through an Excel comment or a Sheets note. The quote and its pin cite (the exact locator) are stored in a hidden source column paired with that evidence column.

**Mark what you checked.** The `Verified` column for each evidence column is left blank for you.

**Expect added apostrophes.** To block formula injection, any cell beginning with `=`, `+`, `-`, `@`, `\t` or `\r` is prefixed with `'` before it is written to CSV, XLSX or Sheets. A quote starting `=HYPERLINK(...)` is written as `'=HYPERLINK(...)`.